Two features in a lake-fishing app repeat the same text to Claude Opus 5 all day. The catch-caption writer uses a 300-token prompt, and the tackle advisor uses a 6,000-token guide to lures and seasons. The developer wants to stop paying full price for both.

Prompt caching, which stores a prompt so that later requests can read it back at a lower rate, helps only one of them. The minimum cacheable prompt length on Claude Opus 5 is 512 tokens. The tackle guide clears that threshold, and the 300-token caption prompt does not.

For the advisor, each cache read is billed at 10% of the Claude Opus 5 base input price: $0.50 per million tokens instead of $5. Writing to the cache costs $6.25 (5-minute) or $10 (1-hour) per million tokens. The 10% rate is not universal, as cache read pricing differs by model.